**Permanent shutdown and new connector URLs**

New URLs for connectors, each of which must be added again, are the cost of cutting off a compromised MCP tunnel in Claude Enterprise, and the step cannot be undone. What it achieves is that the tunnel's connections close. An Owner performs it from the three-dot menu beside the tunnel under **Organization settings > Tunnels**, using the option labeled **Archive**, and then lets the engineer responsible for the stack know that it is done.